# Two fixes that fail: resending and deleting one thinking block

Resending a rejected request, or stripping out the single thinking block the error points to, are natural first reactions to a 400 from the Claude API. Neither resolves the case where your code changed content ahead of thinking on a preserved-thinking model such as `claude-sonnet-5-6`. The resent history holds the same change, so it meets the same rejection, and taking out that lone block falls short even though the error text proposes it. You can recognize this case by the words "bound to a different conversation" in the error message.